Before letting Claude log feed quantities for a fish farm, a developer asks a practical question: if the arguments come through in live fragments, can a missing or mistyped field ever reach the database code?

With eager input streaming (`eager_input_streaming: true` on the tool), the TypeScript SDK parses each tool input when its content block closes. The beta tool runner then validates input for a `betaZodTool` tool against its Zod schema and never calls `run()` on input that fails. A quantity sent as the wrong type therefore does not reach the logging function.

JSON that cannot be parsed at all behaves differently: it rejects the `for await` iteration over the runner, so the loop needs a `try`/`catch`.

Two limits apply. A `betaTool()` JSON-Schema tool is not validated at runtime, so it must validate inside `run`. A truncated input can also pass the schema, so each turn's `stop_reason` still needs checking.